**My Agent SDK app finds my skill, but Claude never runs it. Where do I start looking?**

Look first at the `skills` option you pass to `query()` in the Claude Agent SDK. That option decides which discovered skills (the `SKILL.md` files loaded from disk) Claude may invoke. If you supplied a list, Claude can invoke only the skills named in it, so a skill that loaded correctly stays unused by Claude when its name is missing.

```python
options = ClaudeAgentOptions(skills=["pdf", "docx"])
```

With this Python configuration, Claude can't invoke a skill called `security-check`. Put `"security-check"` in the list to allow it. Leaving `skills` out enables discovered skills, `"all"` allows every discovered skill, and `[]` allows none.